**Getting a refresh token along with the access token**

Access tokens in Claude Platform OAuth, a Beta Service, last up to 1 hour, so an app that keeps billing a customer's Claude organization may want a refresh token to renew them. Whether the token endpoint issues a `refresh_token` depends on the scopes that the customer approved. The scope that provides one is `offline_access`, and without the customer's approval of it the field isn't returned. For billing connections, `offline_access` is never sent alone: it has to accompany `billing:attribution`.